**Disabling usage credits**

Usage credits can be switched off at any time on a paid Claude plan (Pro, Max, or Ultra). The control is in Settings > Usage, the same page where the feature is enabled. Usage credits are what let requests continue at pay-as-you-go pricing after a plan limit is reached, so once they are disabled the account has access only to the usage included in its plan.